For market intelligence that spans brands, the economy and politics, the Claude Marketplace has an entry whose one-line description is "Global market intelligence: brands, economy & politics." That entry belongs to Morning Consult. It takes the form of a plugin, which users can add to Claude from the marketplace page.